**Lead time for registration and certification expiries**

Sixty days is the minimum lead time for a calendar entry on any registration, insurance, audit or certification expiry that affects a grant or bid. The reason offered is that bids which would otherwise have won have been ended when the applicant found its SAM registration expired on the day of submission. Both the minimum and the caution are guidance from grant-rfp-writer, a skill in the Small Business plugin by Anthropic.